**What connecting Areta to Claude allows**

Areta, a Claude marketplace plugin that turns conversations captured with a wearable into memories, names three things in its listing that a user can do after connecting it. The first is recalling what was said. The second is connecting ideas across conversations. The third is turning past discussions into useful drafts and next steps.